An identity, in Claude Tag's agent identity model, is the baseline set of connections and skills that Claude holds everywhere. Admins define it at the workspace level, and every channel inherits it by default. Where it makes sense, admins can override the baseline at the channel level. Anthropic's examples are granting the engineering channel access to GitHub and the data warehouse, and confining a CRM connection to a single private channel.